**How `zoom` scales its crop**

The `zoom` tool in the Claude API's beta computer toolset does more than cut out a rectangle of the screen. After capturing the requested `region`, the crop is scaled up to fill the image budget. According to the beta Messages reference, this is done so that fine details become legible. The region itself is supplied through `BetaComputerZoomInput`:

```json
{
  "region": [50, 60, 250, 160]
}
```